**The Sales plugin and Claude Cowork scheduling**

The Sales plugin is a package of skills and MCP connectors that Jared Sires built for Anthropic's sales team and shipped through Claude Cowork. As Anthropic described it on June 5, 2026, the plugin integrates with Cowork's scheduling feature. That integration lets sales reps queue the plugin's skills to run automatically. The package includes 20-plus skills, among them /customer-context, which pulls a 360-degree account view, and /pipeline-management, which surfaces at-risk deals, forecasting guidance and progression recommendations.